A colleague tells Tomás, a solutions architect at a publishing house, that "Claude is available on Google Cloud," and he finds two sets of instructions that disagree with each other. He suspects that one of them is out of date.

Both can be right, because Google Cloud offers Claude as two services, and each has its own setup. In Claude Models on Google Cloud (Anthropic managed), Anthropic operates the Claude API while Google Cloud handles access. In the Google managed service, Google operates Claude models as part of Google Cloud's Agent Platform.

Tomás should work out which service he has before following any steps. The Python SDK client `AnthropicGoogleCloud` points to Anthropic managed, and `AnthropicVertex` points to Google managed. He then follows the setup written for that service.